Deciding where a Skill will be used belongs early in its design, because that choice fixes what its code can do. A Skill headed for the Claude API has to work offline with pre-installed packages, whereas one for Claude Code can use the network and should keep installs local. On claude.ai, settings make connectivity full, partial or absent. For Agent Skills, the factor that sets the exact runtime environment is the product surface.